**Backdrop `Svg` limits in the Desktop app**

A backdrop `Svg` from a Claude Code mod has limits on its `source` markup in the Desktop app. It may have 128 levels of nested tags, counting the root `<svg>`. It may contain 512 filter elements whose names start with `fe`, such as `<feOffset>` or `<feMergeNode>`, and 256 `<pattern>`, `<mask>`, `<clipPath>`, and `<marker>` elements combined. Past any of these, the `Svg` isn't drawn. Quote every attribute value, or tags that aren't nested can count as levels.